**Will `--dangerously-skip-permissions` really never prompt?**

*I thought skipping permissions in Claude Code meant zero prompts, yet it stopped on an `rm -rf ~` in a command that also had `$(…)` in it. Bug?*

That prompt is intended. A catastrophic removal such as `rm -rf ~` in its plain form already prompted in `--dangerously-skip-permissions` and in auto mode. Claude Code 2.1.208 (July 14, 2026) extended the same treatment to commands that contain `$(…)`, backticks or `<(…)`. From that release, catastrophic removals in such commands prompted in both modes, matching the plain form. So neither mode is completely prompt-free, and putting shell substitution into the command doesn't get a catastrophic removal past the check.